`artifact_type`, `is_shared` and `user_id` are three of the `filter[]` dimensions on the Claude API's beta Get Artifact Activity endpoint (`GET /v1/organizations/analytics/artifacts`), and each has its own value form. `artifact_type` takes a canonical artifact MIME type such as `text/markdown`, or the value `other`. `is_shared` takes `true` or `false`. `user_id` takes a tagged user id, which begins with `user_` and matches the form emitted in responses.

```text
filter[]=artifact_type:other
filter[]=is_shared:true
filter[]=user_id:user_...
```